**One screenshot routine for every computer tool version**

An agent loop that captures the display, resizes the capture to fit the model's image limits, returns it as a `tool_result` and maps click positions back to screen pixels works across Claude API tool versions. Skipping the resize has two possible outcomes. Earlier computer tool versions downscale the oversized capture, so clicks refer to a smaller image than the screen. The capture is refused outright with `computer_toolset_20260801` for computer use and `browser_toolset_20260801` for browser use.